The Beautiful.ai MCP connector has a shared knowledge base, and its Claude marketplace listing says who may write to it: only Beautiful.ai staff admins. The listing also describes the knowledge base as curated. Among the tools the connector exposes is `list_shared_knowledge_notes`.